**Could the agent just read my custom tool's credentials file from the shell?**

*Our self-hosted Claude Managed Agents worker serves a custom database tool, and its password sits in a file on the same machine. The tool has a permission policy. The agent also has `bash`. Am I overthinking this?*

Your concern is valid. Commands the agent runs through the `bash` tool count as code on the worker's host, and a permission policy doesn't restrain such code. The policy only decides whether the model's call to the database tool runs. It does nothing to stop a shell command from going straight to the tool's code or that password file. With self-hosted Managed Agents (beta), a custom tool needing `always_ask` or `auto` belongs in a process the sandbox can't reach.